# Worked example: finding and using session resumption in `hello-world-v2`

A developer wants to learn how the Claude Agent SDK returns to an earlier session in TypeScript. The `hello-world-v2` example in the anthropics/claude-agent-sdk-demos repository is a suitable starting point, because it collects examples for the V2 Session API, the family of functions prefixed `unstable_v2_`.

After running `npm install`, the developer launches the example script with `npx tsx v2-examples.ts` and one mode name. Four modes are available:

| Mode | What it shows |
|---|---|
| `basic` | A basic session |
| `multi-turn` | A multi-turn conversation |
| `one-shot` | The `unstable_v2_prompt()` function |
| `resume` | Session persistence |

The goal here is persistence, so the command is:

```bash
npx tsx v2-examples.ts resume
```

In the developer's own code, the matching function is `unstable_v2_resumeSession`. It takes two arguments, the ID of the session to resume and an options object:

```typescript
await using session = unstable_v2_resumeSession(sessionId, { model: 'sonnet' });
```

The model is specified at resumption just as it is at creation. All three V2 entry points take an options object such as `{ model: 'sonnet' }`, and only its position differs. For `unstable_v2_createSession` it is the sole argument. For `unstable_v2_resumeSession` it follows the session ID, and for `unstable_v2_prompt` it follows the prompt text:

```typescript
unstable_v2_createSession({ model: 'sonnet' });
unstable_v2_resumeSession(sessionId, { model: 'sonnet' });
unstable_v2_prompt('Question?', { model: 'sonnet' });
```